**The three roles in iterative Agent Skill development**

Claude A, the developer and Claude B each contribute something different to iterative Agent Skill development. Claude A, the Claude instance that helps design and refine the Skill, identifies what an agent needs. The developer provides domain expertise. Claude B, an instance that uses the Skill to perform real work, reveals gaps through that usage. With these roles combined, each refinement of the Skill rests on observed behavior rather than on assumptions.